**Q: If I remove both web tools and leave `allowedEgressHosts` empty, the Claude Desktop agent has zero network access, right? Can it still do anything useful?**

Not quite zero. In Claude Desktop on third-party (3P), with `WebSearch` and `WebFetch` in `disabledBuiltinTools` and the egress allowlist `allowedEgressHosts` empty, commands in the agent's sandboxed shell reach no host except those that a plugin declares for its command-line tool. In Code sessions where Claude Code's sandbox doesn't run, such as on Windows, shell commands can reach any host your network allows.

As for usefulness, the agent can still read and write local files, run code against them, and call any MCP servers you've provisioned.